`$client->organization->serviceAccounts` is the Anthropic PHP SDK's accessor for Workload Identity Federation (WIF) service accounts, the non-human identities that federated tokens act as. PHP reaches issuers (registered OIDC providers) at `$client->organization->federation->issuers` and federation rules at `$client->organization->federation->rules`. The C# and Go SDKs expose the same three Admin API resources with dotted, capitalized names that are identical in both languages: `client.Organization.ServiceAccounts`, `client.Organization.Federation.Issuers`, and `client.Organization.Federation.Rules`.